**A colleague told me the Ahrefs plugin for Claude has just one keyword tool, an overview. Is she right?**

She is undercounting. The Ahrefs plugin's listing in the Claude marketplace shows six Keywords Explorer tools, each prefixed with `keywords-explorer-`. The overview she mentioned, `keywords-explorer-overview`, is one. Three more are named for kinds of terms or suggestions: `keywords-explorer-matching-terms`, `keywords-explorer-related-terms` and `keywords-explorer-search-suggestions`. The final two have volume in their names: `keywords-explorer-volume-by-country` and `keywords-explorer-volume-history`. Keyword research and discovering keyword opportunities are among the uses the listing gives for the plugin, which it describes as "SEO & AI search analytics".